**Q: Should I worry about this line from my Claude Code mod?**

```
first-mod: its session.start ran again in a fresh copy; the $.prompt.submit call it had already made was not made again
```

No, there's nothing to fix. Claude Code loaded your mod's module again, for example after the hooks worker (the thread installed mods share) crashed and was replaced, and the fresh copy ran its `session.start` hook. The call named in the line, which can be `$.prompt.submit`, `$.command.run`, or `$.agent.spawn`, resolved with the result of its first run instead of running again. Your mod therefore doesn't submit the prompt, run the command, or start the subagent twice. Everything else in the hook ran as usual. This behavior applies from Claude Code v2.1.292; earlier versions repeated the call.